Anthropic's recommended endpoint type for Claude on Amazon Bedrock (`bedrock-runtime`) is the global endpoint. Requests sent to it are routed dynamically, each one going to a region that has capacity available, which yields maximum availability and uptime. No pricing premium is attached. Since the serving region is chosen dynamically and is not tied to a specific geography, the global endpoint suits applications with flexible data residency best.